A construction firm's analyst keeps project texts in a Python dictionary called `docs`, with IDs such as `plan.md` as keys. Today he pastes entries into chats by hand, and he would rather have Claude fetch one by its ID.

A read tool on a Model Context Protocol (MCP) server does this. With version 1 of the MCP Python SDK, where `mcp` is a `FastMCP` server and `Field` is imported from Pydantic, the full tool is:

```python
@mcp.tool(
    name="read_doc_contents",
    description="Read the contents of a document and return it as a string."
)
def read_document(
    doc_id: str = Field(description="Id of the document to read")
):
    if doc_id not in docs:
        raise ValueError(f"Doc with id {doc_id} not found")

    return docs[doc_id]
```

A known ID returns the stored content. An unknown one raises a `ValueError` whose message includes the ID that was requested.